**Watching a single participant's video through Zoom RTMS**

One participant at a time is the limit for individual video in Zoom RTMS: subscribing to a second person replaces the stream of the first. To get that one stream, the Zoom plugin's RTMS troubleshooting guide (knowledge-work-plugins repository, Anthropic) has the app track camera availability through `PARTICIPANT_VIDEO_ON` and `PARTICIPANT_VIDEO_OFF`, pick a single `user_id`, send a `VIDEO_SUBSCRIPTION_REQ` and then wait until `VIDEO_SUBSCRIPTION_RESP` comes back. The first step of the sequence, before any of these, is opening the video media socket with `VIDEO_SINGLE_INDIVIDUAL_STREAM`.